**Custodial data for client reviews in Claude**

To see which clients need attention, look over client information or get ready for reviews, an advisor can draw on custodial data inside Claude: money-movement status, alerts, cost basis, transactions, positions and balances. This data comes from Schwab Advisor Services, and it reaches Claude through the Charles Schwab connector, one of the new connectors Anthropic released in Claude for Financial Advisors.